A graduate student in linguistics copied a setup snippet for calling Claude through Google Cloud's Vertex AI with the Anthropic Python SDK. One value in it looks suspiciously generic, and she wonders whether she should leave it alone, make up a name, or look something up:

```python
from anthropic import AnthropicVertex

client = AnthropicVertex(region="global", project_id="your-project-id")
```

She should look it up. `AnthropicVertex` is the SDK's client for Vertex AI, and its `project_id` argument has to hold the actual ID of her Google Cloud project. The text `"your-project-id"` is only a placeholder. To find the real value, she opens the Google Cloud Console and checks the project selector. She then pastes that ID between the quotes in place of the placeholder and runs the cell.